**Instructions from every repository in the session**

Sofia maintains a design-system repository that usually joins sessions as the second or third checkout. Worried that her conventions get ignored, she has been pasting them into each session by hand.

She can stop. In Claude Code self-hosted environments (public beta on Team and Enterprise plans), the runner, which executes cloud sessions on company infrastructure, passes every repository in a multi-repository session to Claude Code as an additional directory. Each repository's `CLAUDE.md` instruction file loads wherever the session starts. Outside a project thread, each repository's skills load too; in a project thread they don't, so such skills go in the runner image.

Project settings follow a different rule: at most one repository's `.claude/settings.json` takes effect. PR Steward sessions are an exception for instructions, loading no `CLAUDE.md` from the runner and reading the repository's instruction files from its default branch.